**Decision guide: will Anthropic Sandbox Runtime (srt) let an allowed hostname resolve to this address?**

The srt proxy checks the addresses of an allowed hostname before dialing it directly. These questions show how an address is treated.

**Is it in a built-in denied range?** Those are loopback (`127.0.0.0/8`, `::1`), unspecified (`0.0.0.0/8`, `::`), link-local (`169.254.0.0/16`, `fe80::/10`), multicast (`224.0.0.0/4`, `ff00::/8`) and broadcast. Cloud instance-metadata and platform endpoints outside link-local are denied too: `100.100.100.200`, `168.63.129.16`, `192.0.0.192`, `fd00:ec2::/32`, `fd20:ce::254`, `fd00:c1::a9fe:a9fe` and `fd00:42::42`. No configuration is needed.

**Is it denied but wanted?** Put the IP literal, on the needed port, in `allowedDomains`. Literal entries are left alone, and a hostname may then resolve to that address. For `myapp.test` mapped to a local server in `/etc/hosts`, the allowlist is `["myapp.test", "127.0.0.1:3000"]`; there is no separate carve-out list. An IP literal in `deniedDomains` still wins. `localhost` and `.localhost` names resolve only to loopback or an allow-listed literal.

**Is it private-use space?** That is not denied by default, as allow-listing an intranet hostname is legitimate. To block it, use `network.deniedResolvedAddresses`, which takes unbracketed IPv4 or IPv6 addresses and CIDR ranges and covers any port, for example `["10.0.0.0/8", "172.16.0.0/12", "192.168.0.0/16", "100.64.0.0/10", "fc00::/7"]`.

**Does it reach the host without being assigned to it?** A router port-forward, a container or VM host-gateway alias, or a cloud instance's 1:1-NAT public address is not covered automatically and must go in `deniedResolvedAddresses`.

**Is it an IPv4 answer meant to be caught by an IPv6 range?** The result is unreliable. A range such as `::/0` covers the IPv4-mapped block (`::ffff:0:0/96`) yet matches IPv4 answers only on some runtimes. List the two families separately.